**`platform.claude.com` for Claude Platform on AWS customers**

`platform.claude.com` hosts the standard Claude Console, and Claude Platform on AWS uses it with access federated through AWS IAM. Sign-in begins on the AWS side:

1. Assume an IAM role that has `aws-external-anthropic:AssumeConsole`.
2. Open the Claude Platform on AWS page in the AWS Console.
3. Pick **Admin** or **Developer**, then click **Sign in**.

The AWS Console then issues a JWT and sends the browser to the Claude Console.